**Q: Our network reviewer wants the request path for a Claude Enterprise MCP tunnel. Which side opens the connection, and where is traffic decrypted?**

Your side opens it. The tunnel client, `tunnel-client`, runs in your network, makes outbound connections to Anthropic using a connect token, and stays connected.

When a member uses the connector in claude.ai, Claude's encrypted request arrives at the tunnel client, which passes it on, still encrypted, to the proxy, `mcp-proxy`. Decryption happens at the proxy. It matches the request's hostname to a route, the named pointer to a Model Context Protocol (MCP) server's internal URL, and forwards the request to that server. The response retraces the path: from the server to the proxy, then encrypted through the tunnel client and back to Claude.